Priya maintains a payments library and spends an afternoon typing "keep going" into Claude Code. Claude fixes two failing tests and hands control back, she nudges it, and it fixes two more and stops again. She wants it to continue until the whole suite is green.

The `/goal` command in Claude Code does this. It sets a completion condition, and Claude works toward that condition without a prompt for each step. When a turn ends, a model checks whether the condition holds. If the model judges it not yet met, Claude begins another turn instead of returning control to Priya.

She types the command once, followed by the outcome she wants:

```text
/goal all tests in test/payments pass
```

From then on, the check after each turn does the job of her repeated "keep going" messages.